**How do I kill a leaked MCP tunnel token in Claude Enterprise, and will it take anything down?**

An Owner (Owner or Primary Owner) revokes it on the tunnel's page, opened from **Organization settings > Tunnels** in claude.ai:

1. Look under **Setup tokens** or **Connect tokens**, depending on which kind leaked.
2. Identify the token by its partial **Token** value.
3. Open its three-dot menu and select **Revoke**.

Expect an interruption if it is a connect token. Every cluster or host that uses the revoked connect token disconnects and stays disconnected until it receives a new one. After checking the tunnel's certificates and tokens, the Owner creates new connect tokens and the engineer who runs the tunnel stack deploys them.